Every correlation taken from a plant historian whose clock is several minutes off has been corrupted without anyone noticing, hand-built spreadsheet analyses included. An unknown drift uncovered while checking time alignment therefore deserves a report to the plant's IT, separate from the root cause investigation that found it. Claude for Manufacturing states this in the time-alignment reference of its `root-cause-capa` skill, under the heading "An observed skew is itself a finding".